**Does MCP actually enforce the link between a sampling request and the client call behind it, or is it just a convention?**

When SEP-2260 was written (created 2026-02-16), the Model Context Protocol Data Layer did not enforce the link. It is still more than a convention. The proposal states that `roots/list`, `sampling/createMessage` and `elicitation/create` requests logically MUST be associated with a valid client-to-server JSON-RPC Request Id, which is the identifier of a request the client sent to the server.

The lack of enforcement therefore did not make unassociated requests permitted. A server that sends `sampling/createMessage` while handling `tools/call` should be able to tie it to that call's Request Id. SEP-2260 does not reflect protocol changes made after finalization, so consult the current MCP specification for how this stands now.